**Q: Claude specs list a "reliable knowledge cutoff" and a "training data cutoff." Which one matters for Claude Mythos 5, and what does "reliable" mean there?**

For Claude Mythos 5 you don't have to choose, since both dates are January 2026. The reliable knowledge cutoff is the date through which a model's knowledge is most extensive and reliable, so it's the one that tells you how far you can lean on what the model knows. Neither date is the release date: Claude Mythos 5 was released on June 9, 2026, several months after its cutoffs. Some other models have later reliable cutoffs, such as June 2026 for Claude Fable 5.2 and October 2026 for Claude Opus 5.6.